`fallbacks` and the server-side fallback beta belong on later requests of a conversation as well as on the opening one. Server-side fallback is the beta Claude Messages API feature that retries a refused request on another model, and the `fallbacks` field says which models to use. With the Anthropic Python SDK, where `messages` holds the conversation so far, each later turn repeats both settings:

```python
response = client.beta.messages.create(
    model="claude-opus-5-6",
    max_tokens=1024,
    fallbacks="default",
    messages=messages,
    betas=["server-side-fallback-2026-07-01"],
)
```